**We run our tunnel on Helm in two clusters and on Docker Compose with a second host added later. Does one fingerprint command cover all of that?**

No. When you audit the certificate authority (CA) certificates of a Claude Enterprise MCP tunnel, print the CA fingerprint separately for each install, and point the command at the right target:

- **Helm:** use that install's own name and cluster context.
- **Docker Compose:** use that install's own deployment directory.

The added host uses its first host's CA, so don't expect a distinct CA for it. Stopped installs count too, as do installs that share a cluster or host. Once the list is complete, compare it with **Certificates** on the tunnel's page in **Organization settings > Tunnels**.